Every time the engineers ship a new endpoint, a technical writer named Owen finds out a week later and scrambles to update the reference pages. He would like a Claude Code agent that handles API docs. The AI-Assisted Agent Generation Template in the plugin-dev plugin (anthropics/claude-plugins-official) shows such a case as its documentation example. The request sent to Claude reads:

```
Build an agent that writes and updates API documentation. It should analyze code and generate clear, comprehensive docs.
```

The result given for it is an agent file with the identifier `api-docs-writer`. Its trigger description, the text saying when the agent should be used, is written as prose. The body has a "When to invoke" section covering two situations: proactive doc generation after new API surface, and explicit doc requests. The first addresses Owen's late discoveries, and the second lets him ask for docs directly.